**The `build-agent` Skill in Anthropic's Small Business Plugin**

A plugin for small businesses cannot ship a ready-made workflow for every trade. The `build-agent` skill, found at `small-business/skills/build-agent/SKILL.md` in the GitHub repository anthropics/knowledge-work-plugins, is the Small Business plugin's answer to that limit. By its own account, it exists so the plugin does not have to carry every industry's workflow. It names two routines that no catalog can cover: a septic contractor's permit routine and an insurance agency's carrier commission reconciliation. Those owners can build the workflows themselves.

The skill takes a task that an owner keeps doing by hand and turns it into a named, reusable skill, one the owner can trigger by name or put on a schedule. Its description says to use it whenever the owner describes something repetitive they wish were automatic. Sample phrasings include "I do this every week," "build me an agent," "automate this for me," "turn this into a workflow" and "I want this to happen every Monday." An explicit request is not required, because the description also covers an owner who merely describes a routine without asking for automation.

The work proceeds in seven steps:

1. Watch the task happen, or hear it described.
2. Separate what varies from what stays fixed.
3. Find the approval gates, the points where the new skill stops for the owner's permission.
4. Write the skill.
5. Test it on a real case.
6. Register it with the router and set the cadence.
7. Share it with the team, with approval.

The router in step 6 is `smb-router`, which lets plain-English requests reach a skill.